Bounded concurrency lets a Claude app eval runner execute many cases simultaneously while limiting how many requests are in flight. The bound is set near the account's rate limit, and in Python something like an `asyncio.Semaphore` enforces it. Run this way, a full pass finishes in minutes instead of hours, and that fast turnaround makes iterating on the result practical.